Claude Fable 5 does not behave identically to Claude Opus 4.8, and several of the differences might require updates to prompts or to scaffolding, meaning the code and tooling wrapped around the model. A migration is also a good occasion for an audit. With capability improvements of this size, a developer can go through the existing instructions, tools, and guardrails and decide which ones Claude Fable 5 still needs.